Ten seconds to approve a price, or a rebuild from scratch: that is the gap said to depend on whether a business owner can see the earlier jobs that a quote was based on. Claude is therefore told to display those jobs, called comparables, in every review of a drafted proposal. The claim and the instruction both belong to the proposal-builder skill's output template in Anthropic's Small Business plugin.